After his upload script finishes without errors, a junior analyst at an accounting practice is unsure which value to save for later requests. He has been noting down the readable name he chose. The value he needs comes from the object that `client.skills.create` returns when it uploads a custom skill (a folder of instructions for Claude) in the Anthropic Python SDK. In the Claude Cookbook custom Skills tutorial (published October 15, 2025), that object carries `id`, `display_name`, `latest_version_id`, `created_at` and `source`.

```python
from anthropic.lib import files_from_dir

skill = client.skills.create(display_name=display_name, files=files_from_dir(skill_path))
record = {
    "skill_id": skill.id,
    "display_name": skill.display_name,
    "latest_version_id": skill.latest_version_id,
    "created_at": skill.created_at,
    "source": skill.source,
}
```

The field to keep is `skill.id`. It is what he passes as `skill_id` inside the `container` parameter when a message request uses the skill.